**Q: I set `ANTHROPIC_FOUNDRY_API_KEY` in my container and figured that's all the config there is. Anything else for Claude in Microsoft Foundry?**

The key is half of it. The Anthropic SDK's Foundry client does pick up `ANTHROPIC_FOUNDRY_API_KEY` automatically when it is defined, but API key authentication also requires telling the client where to connect. Give it either your Foundry resource name, such as `example-resource`, or a base URL, such as `https://example-resource.services.ai.azure.com/anthropic/`. Provide only one of the two.

Those values can come from the environment as well: `ANTHROPIC_FOUNDRY_RESOURCE` for the name, or `ANTHROPIC_FOUNDRY_BASE_URL` for the URL in every SDK except C#.